**Choosing where a dream writes its result**

A caller creating a dream, the asynchronous memory-reorganizing job in the Claude API's beta Dreams API, can pick the memory store that receives the result. Two choices exist, `update_existing` and `create_new`, and a request to `POST /v1/dreams` that makes no choice gets `create_new`. The setting is named `output_behavior`, and its type is `BetaOutputBehavior`.